**Our shared request builder adds `fallbacks` to every Claude call. Will a batch just ignore it?**

No, it gets rejected. `fallbacks` is the Messages API parameter for server-side fallback, and it belongs to the small group of parameters that the Message Batches API doesn't support. Server-side fallback doesn't apply to batches, so including `fallbacks` in a batch request returns a validation error instead of being skipped. Give your builder a batch path that leaves the parameter out. While you're there, check for other unsupported settings that a shared builder might add, such as `stream: true` and `speed`, since those return validation errors as well. Refused batch requests have to be handled by retrying them, not through `fallbacks`.